How firm an overdue-invoice reminder is can be read from its subject line. The most direct version, `Past due notice: Invoice #[N] — $[amount] ([X] days overdue)`, heads a Firm email. The middle version, `Following up: Invoice #[N] — $[amount] past due`, heads a Neutral one. The softest, `Quick reminder: Invoice #[N] for $[amount]`, belongs to the Gentle tone. These are the templates used by invoice-chase, the skill in Anthropic's Small Business plugin that matches reminder tone to a customer's payment history.